**How Claude Tag reaches Stripe**

Claude Tag can be connected to Stripe so that Claude answers billing and subscription questions. The ability follows the connector: Claude can take such questions in any channel where the Stripe connector is on.

Four properties describe how the connection works.

*Identity.* Claude signs in to Stripe with a credential of its own. It does not act with the credential of a person.

*Transport.* The connector makes calls to Stripe's HTTP API. It should not be confused with an MCP server, and it is also distinct from a personal connector that a member has in claude.ai.

*Know-how.* The connector is meant to be paired with the Stripe plugin from Anthropic's plugin marketplace, which is what lets Claude know how to call the Stripe API. An admin adds the plugin on the **Skills and plugins** tab of the Claude Tag admin settings, which is a different tab from **Claude's connectors**, where the connector itself is created.

*Credential handling.* A component called the Agent Proxy injects the Stripe credential. The injection happens at the network boundary, outside the sandbox.

Suppose a teammate mentions `@Claude` in a channel where the connector is on and asks about a customer's subscription. The plugin supplies the knowledge of how to call the API, the request goes to Stripe over its HTTP API, and the Agent Proxy adds Claude's own credential at the network boundary.